**Can I run a plain `docker compose up -d` on the new project and start everything at once? No-gap change, MCP tunnel, Claude Enterprise.**

Start only the proxy first. In the no-gap Docker Compose procedure, the second project's `mcp-proxy` comes up alone and is checked before its tunnel client runs. From the install's deployment directory, record the project names, then start it:

```bash
OLD=$(docker compose config | sed -n 's/^name: //p'); NEW=mcp-tunnel-$(date +%s)
docker compose -p "$NEW" up -d mcp-proxy && sleep 5 && docker compose -p "$NEW" logs mcp-proxy
```

The output must include `mcp-proxy listening`. Only then do you start the new tunnel client, whose connection lets members' calls reach the new project. If the line is missing, run `docker compose -p "${NEW:?}" down` and fix or undo the edit at once.